Conflating object types is the first of the common pitfalls listed in the Common Room plugin's Prospector usage guide. The rule attached to it tells Claude never to mix `ProspectorCompany` results (net-new companies) and `Organization` results (accounts already in Common Room) in the same list. The Common Room plugin is a partner-built plugin in the GitHub repository anthropics/knowledge-work-plugins.